Priya runs a small courier business and wants an app that knows where her drivers and customers are. She plans to build it with an AI assistant's help and wonders whether something ready-made covers maps and places.

The Claude plugin marketplace on claude.com lists a plugin called Mapbox that addresses this. Its maker is Mapbox itself. According to the listing, the plugin provides two kinds of things: Mapbox skills and MCP servers. Both are meant for building location-aware applications with AI, which is the kind of software Priya has in mind, since her app depends on where people and parcels are.

She can find the listing at https://claude.com/marketplace/plugins/mapbox. The page names Mapbox under "Made by" and offers a "View source" link under "Plugin source", where she can look at the plugin before deciding to install it.